The bar-prep-questions skill in the law-student plugin of Anthropic's claude-for-legal repository includes a set of instructions headed "Confidence discipline." They rest on two statements: "Every question generated states a rule" and "A wrong rule stated confidently is worse than no question." From these the skill derives its directions on when Claude writes a practice bar question normally, when it flags doubt, and when it declines to write one.